`client_tool_results` belongs to `web_fetch.url_sources` in `anthropic_beta_bedrock_agent`, the Anthropic Terraform provider's resource for a Managed Agents agent on Amazon Bedrock. It sets which custom tools' results contribute URLs that the `web_fetch` tool may fetch. The choices are "all", which is the default, "none", or an `only` or `except` list. Each name in a list must be a custom tool in the same `tools` array. In this example, `lookup_docs` is a placeholder for such a tool.

```terraform
url_sources = {
  client_tool_results = {
    only = { tools = [{ name = "lookup_docs" }] }
  }
}
```